**We'd like Claude Code traces from our platform team only. How do I scope that with Claude apps gateway policies, and what if someone in another group sets the variable on their own laptop?**

Tracing on a client requires `CLAUDE_CODE_ENHANCED_TELEMETRY_BETA=1`, so set it to `1` only in the managed policies whose groups you want traced, here the platform team's.

Watch the catch-all. A policy that doesn't set the variable inherits the value from your `match: {}` policy if that policy sets one, so a `1` there spreads to every policy that's silent about it.

To keep a group's clients from sending traces even when a developer sets the variable locally, set it to `0` in the `env` block of that group's policy:

```yaml
env:
  CLAUDE_CODE_ENHANCED_TELEMETRY_BETA: "0"
```